# Briefing: Prosper Global's Claude deployment

**The organization.** Prosper Global is a global humanitarian organization whose portfolio covers more than 200 programs across 35+ countries. Anthropic interviewed it for a "Claude for Nonprofits" Q&A about a Claude pilot that involved 13 teams. In that pilot, 98% of users reported faster workflows with Claude.

**The person in charge.** Nayid Orozco holds the title of AI Solutions and Delivery Manager and works in Prosper Global's Technology for Development group. Orozco is responsible for the deployment, which means administering the Enterprise workspace and setting the guidelines that govern what data can be used. The role also makes Orozco the link between the teams that use Claude and their colleagues in legal and data protection.

**The main users.** By Orozco's account, two teams rely on Claude most heavily. One is the Community Accountability team. The other is the monitoring, evaluation, and learning (MEL) team, whose work measures how effective the programs are and what outcomes they reach.

**What Orozco says has changed.** In many sectors, Orozco noted, the argument is about whether AI competes with people or merely helps teams do familiar work somewhat faster. Orozco sees humanitarian work as a different case: "AI lets us do things we simply could not do before or were never going to be resourced to do—even though we knew they mattered." The example given was synthesizing large bodies of evidence and learning and drawing insight from them, which had been out of reach for Prosper Global in most cases. Orozco said Claude brings this within reach at the fast pace of humanitarian work, letting Prosper Global take a real step toward being a learning organization instead of only aspiring to be one.